**Finding out which plugin rate limit refused a request**

A marketplace validation in the Plugins API (Claude Enterprise only) is subject to two limits, 300 reads per minute and 10 validations per minute, so a refusal could come from either. On a `429 Too Many Requests`, the rate-limit headers describe the limit that did the refusing. Otherwise, validation responses describe the 10-per-minute limit. Those headers are named `anthropic-ratelimit-requests-*`. How many seconds to pause before trying again is given by the `retry-after` header.